**Q: Does report-pack do all its own number crunching, or does it lean on other skills? I'm guessing it's mostly a wrapper.**

Your guess is right. The report-pack skill in Anthropic's Small Business plugin chains two other skills from the same plugin. `report-builder` produces the pack itself, and `business-pulse` wraps it in a snapshot of the business so the numbers come with context the owner can act on. The skill states its premise directly: owners already have the report they want in their head, and what they lack is having it show up on Monday without chasing it. Getting the report to arrive on its own is described as the whole job of report-pack.